**Earlier `tool_result` blocks remain usable in later turns**

A `tool_result` block returns a tool's output to Claude, and once appended to `messages` it is part of the history for later Claude API requests. Claude can draw on it in a later turn instead of calling the tool again. An illustrative inventory agent on `claude-opus-5-6` shows this. In the first turn, about product MUG-7, it looks up supplier SUP-2 with a `get_record` tool and gets "lead time: 4 weeks, minimum order: 200 units". Asked next about MUG-9, it fetches only the MUG-9 record and skips a second SUP-2 lookup.